**Seeing cost, usage, and limits for every Workspace**

Someone who wants to compare cost, usage, and limit values from one Workspace to another in the Claude Console needs a view that spans all of them. Holders of the Billing role at the organization level have it. A finance teammate with that role could, for example, check usage in each of the organization's Workspaces.